Code execution, the tool that gives Claude a container for running commands, must be included in any Claude API request that uses Agent Skills, pre-built or custom. Skills run inside that tool's container. The container is a sandbox with two limits that affect Skill design: nothing in it can reach the network, and packages cannot be installed at runtime. A Skill's scripts have to work within both limits when called through the API.